# How an agent perceives a skill script

Agent Skills can include executable scripts in a `scripts/` directory, which an agent runs as shell commands. The agent decides what to do next from the text that the script writes to stdout and stderr. That text is the working interface between the two, and a handful of design choices make it far easier to use.

The first text that matters is the `--help` output, the main way an agent learns how a script is called. It should hold three things: a short description, the flags on offer and examples of usage. Brevity counts, because the help text lands in the agent's context window next to everything else that the agent is handling.

Error messages are the second kind of text. Whatever an error says directly shapes the attempt that follows. A message such as "Error: invalid input" reveals nothing and costs a turn. A useful one states what went wrong, what the script expected and what to try:

```
Error: --format must be one of: json, csv, table.
       Received: "xml"
```

This version names the flag, lists the accepted values and repeats the rejected one, so the agent can correct the call.

Agents may also retry commands, so a script should be idempotent, meaning that running it again does no harm. For a step that creates something, "create if not exists" is safer than "create and fail on duplicate," because a repeated run then finds the existing item and does not end in a failure.